An engineering manager wants a breakdown, model by model, of what her team's code-review agent consumes. The developer on the task has started tallying calls by hand in his TypeScript Agent SDK loop and worries about missing the ones made internally.

The `modelUsage` field on `SDKResultMessage`, the final result message, provides the breakdown, keyed by model name. It totals every model call made through the query pipeline during the `query()` call: the main loop, subagents, and internal calls such as compaction and Workflow agents. Some helper calls outside that pipeline, such as token-counting requests, are excluded.

```typescript
function breakdown(result: SDKResultMessage) {
  for (const [model, totals] of Object.entries(result.modelUsage)) {
    console.log(model, totals);
  }
}
```

A call that resumes a session also counts per-model totals restored from the session's earlier calls. In streaming-input sessions the totals are cumulative, so he reads the latest result instead of summing.